While debugging a multi-agent test runner, Kwame wants two details in each log line: whether the sending session skips permission prompts, and which helper agent wrote the message. He has been asking agents to sign their notes.

Two fields on a TypeScript Agent SDK `peer` origin, which describes a message from another Claude Code agent, cover this. `fromMode` is the sending session's permission class, either `bypass` or `prompting`. Claude Code reads it in the receiving session when it applies the inbound controls. The field requires Agent SDK v0.3.234 or later.

`senderTaskId` is the sender's agent ID, and Claude Code sets it. It is absent for a cross-session peer, meaning another of Kwame's own sessions, so those log lines will have no agent ID.

```typescript
function logPeer(origin: SDKMessageOrigin) {
  if (origin.kind === "peer") console.log(origin.fromMode, origin.senderTaskId);
}
```